A nurse tinkering on her day off asks whether her Cardputer can be flashed entirely from the laptop, without touching the device. According to the m5-onboard skill in the cwc-makers plugin, it cannot. On native-USB boards the flash stage cannot proceed without a manual button press, and there is no software path. She has to put the device into download mode using the buttons on its back:

1. Press and hold the G0 button.
2. While still holding G0, briefly press and release the RST button.
3. Keep holding G0 for about one more second, then release it.

A fully dark screen means that download mode is active. If the device reboots into UIFlow, its firmware, G0 was released too early, and she should try again and hold it longer.